Before a call with a retired couple, their advisor wants the actual page behind a figure that her prep document cites to CAIS, kept where she can open it quickly.

Claude fetches cited pages with the CAIS tool `render_citation_page`, which returns them as JPEG images. If every page came back whole, the CAIS rules in the Claude for Financial Advisors plugin tell Claude to put it in front of her in one of two ways. Claude can show the page, or it can save each page as a `.jpg` file beside the document, named for the document and page, and link to it. A saved page must be written by a tool working from the result itself. The rules also tell Claude to say which document and page it is.